Captions on a community theater's newsletter keep arriving chopped in half. A Bash script asks Claude for the captions over cURL and cuts the reply out of the response with a `sed` pattern that stops at the next double quote. Any caption that quotes a line from the play ends early.

The pattern is the cause. Claude API responses are JSON, and a JSON string can contain any character, so regex parsing with `grep` or `sed` breaks on quotes, escapes or multi-line content. Fields should be extracted with `jq`, a tool that parses the JSON itself.

```bash
response=$(curl -s https://api.anthropic.com/v1/messages \
  -H "Content-Type: application/json" \
  -H "x-api-key: $ANTHROPIC_API_KEY" \
  -H "anthropic-version: 2026-10-21" \
  -d '{"model":"claude-opus-5-6","max_tokens":16000,"messages":[{"role":"user","content":"Caption a Hamlet photo with a quoted line."}]}')

echo "$response" | jq -r 'first(.content[] | select(.type == "text")).text'
```